**Q: What is "Claude Models on Google Cloud (Google managed)"? Same thing as Vertex? And can it run code or fetch URLs for me?**

It is the docs' name for Claude on Google Cloud Vertex AI, and it does neither: code execution and web fetch are both unsupported. Among server-side tools, Vertex AI has two. One is tool search, and the other is basic web search, `web_search_20250305`, without the dynamic filtering of the `_20260209` version.

Vertex AI also lacks the advisor tool, Agent Skills in the Messages API, programmatic tool calling, the MCP connector, Managed Agents, self-hosted sandboxes, message threads, `inference_geo`, OpenTelemetry API spans, Message Batches, the Files API and the Models API. "Claude Models on Google Cloud (Anthropic managed)" is a different offering, and this list doesn't describe it.